**Q: We don't host protected-resource metadata at a well-known path. Our MCP server just advertises it in the challenge header on a 401. Is that enough for the Claude Office add-ins?**

It can be, under two conditions. For a connector in Claude for M365 on a third-party platform, a server that names its protected-resource metadata only in the `WWW-Authenticate` header of a `401` must also expose that header through CORS:

```
Access-Control-Expose-Headers: WWW-Authenticate
```

In addition, the address inside the header has to be on the MCP server's own origin. The add-in ignores an address that points anywhere else.